**On-call setups and the initial Claude Tag reply mode**

Attaching a Slack channel to an on-call setup before Claude is first used there can change how Claude starts out. A channel with no stored reply mode, shown as `null` by the Claude Tag API (beta, Claude Enterprise only), would otherwise use `automatic` unless someone chose a mode in Slack. The on-call channel can instead begin in a mode where Claude doesn't stop reading of its own accord, and whoever attached it may select a different one. That mode is `always_awake`, labeled **Always awake** in claude.ai.